Teams at an agricultural-equipment maker keep discovering new add-ons in Claude's shared Slack configuration by accident. A developer wants an automatic "what was added, what was dropped" note.

The Activity Feed carries this for Claude Tag. A change to the plugins of a Bundle, the configuration attached to Slack channels or workspaces, records `ccr_agent_proxy_profile_updated` with `plugin_ids` in `updated_fields`. The fields `plugin_ids_added` and `plugin_ids_removed` each list up to 100 plugins.

Before writing the note, look at `plugin_ids_incomplete`. An event that has no value for it doesn't name the plugins that changed, so the note can say only that plugins were edited. A value of `true` means the lists might leave some out. In either case, read the Bundle's plugin list for the current state. The Claude Tag API is in beta and available to Claude Enterprise organizations only.